Private keys and tunnel tokens are secrets, and an organization's existing secrets-management practices should cover them while they are stored. A running deployment needs watching too, so that an error, a warning or an unusual pattern of traffic in the tunnel stack's logs triggers an alert. Among the hardening recommendations for Claude Platform MCP tunnels (research preview), these duties are known as protecting credentials at rest and monitoring logs.